**Q: Steps in the LSEG bond basis command, in order?**

A: The LSEG Financial Analytics Plugin's `/analyze-bond-basis` command runs a seven-step workflow. First, Claude gathers input from the user: the bond future's RIC identifier and an optional market data date. Second, it prices the bond future. Third, it prices the cheapest-to-deliver (CTD) bond that the second step identified. Fourth, it computes the implied repo rate. Fifth, it tracks the historical basis. Sixth, it adds sovereign credit context. Seventh, it synthesizes the report. Steps two through six each call one LSEG tool, in this order: `bond_future_price`, `bond_price`, `interest_rate_curve`, `tscc_historical_pricing_summaries` and `credit_curve`.